**Q: I pushed my Claude API key to a public GitHub repo by mistake, and then Anthropic emailed me about it. How did they know, and why did my key stop working?**

Anthropic takes part in GitHub's Secret scanning partner program. GitHub actively scans public repositories for exposed Claude API keys, and when it detects one, it notifies Anthropic immediately. Anthropic then deactivates the exposed key automatically to prevent abuse, which is why yours no longer works. The affected user also gets a detailed email notification from Anthropic about the incident, and that is the message you received.

Note the scope: this scanning covers public GitHub repositories, and it is an extra layer of protection on top of your own key handling.